To find out what share of billed output tokens went to extended thinking in a Messages API call, read the `usage` object of the response. The count sits at `usage.output_tokens_details.thinking_tokens` and comes without any beta header. A streaming client has to wait for the last `message_delta` event, which is the only event where the breakdown appears.